**Incident write-up: a memory store kept changing after a write freeze**

*Background.* A team on Claude Platform on AWS, which authorizes each API route through an AWS IAM action prefixed `aws-external-anthropic`, wanted a memory store left untouched during a data migration. A memory store holds individual memories along with their version history.

*First attempt.* The team denied `aws-external-anthropic:Create*` and `aws-external-anthropic:Delete*` for its maintenance role. That covered `CreateMemoryStore` (`POST /v1/memory_stores`) and `DeleteMemoryStore` (`DELETE /v1/memory_stores/{id}`), yet a cleanup script went on adding and removing memories. Those calls need neither action. Creating, updating or deleting one memory falls under `UpdateMemoryStore`, and so does redacting a version with `POST /v1/memory_stores/{id}/memory_versions/{id}/redact`. The same action covers `POST /v1/memory_stores/{id}`. Archiving through `POST /v1/memory_stores/{id}/archive` was also still open, because it uses `ArchiveMemoryStore`.

*Second attempt.* The deny list was rewritten with all four write actions:

```text
aws-external-anthropic:CreateMemoryStore
aws-external-anthropic:UpdateMemoryStore
aws-external-anthropic:ArchiveMemoryStore
aws-external-anthropic:DeleteMemoryStore
```

Every write route under `/v1/memory_stores` was now closed, but new memories still appeared. The role held `CreateSession`, which lets a principal attach a store to a session. The attachment defaults to `read_write` access, and the session's agent can then write to the store.

*How the writes were found.* An engineer located the store with `ListMemoryStores` (`GET /v1/memory_stores`) and inspected it with `GetMemoryStore`. Besides `GET /v1/memory_stores/{id}`, that action authorizes reading every memory under `/v1/memory_stores/{id}/memories` and the history under `/v1/memory_stores/{id}/memory_versions`. No new grant was needed, since the engineer had `AnthropicReadOnlyAccess`. Its `Get*` wildcard includes `GetMemoryStore`, as do those of `AnthropicInferenceAccess` and `AnthropicLimitedAccess`.

*Follow-up.* The team's freeze procedure now reviews who holds `CreateSession` in addition to denying the four store actions.